A self-hosted Claude Managed Agents server that requests a fresh model gateway token for each model call may be receiving tokens with no stated expiry. Under the `oauth_exchange` supplier, which trades a signed assertion for an access token at your OAuth token endpoint, such a token gets sent without being kept for later calls. This happens when two things are both missing: an `expires_in` field in the token endpoint's reply and an `exp` claim in the token.